**A scanned page that looked small enough**

A developer scans a page at 1075x1520, sees that both numbers are below 1568, and draws the boxes from a Claude API response straight onto the scan. The boxes miss their targets. The model was on the standard tier (every Claude model except Claude 4.7 and later), and it worked from a 924x1307 version. Side length was never the problem. Dividing each side by 28 and rounding up gives 39 and 55, whose product is more than 1568, the tier's maximum visual tokens.